A research software engineer is studying how a shortened chapter of a trial forecast should be formatted. She needs to know what happens to its headings, image lines and references, and whether extra commentary comes back with it.

The condense_part prompt of the Clinical Trial Forecast skill (Anthropic's repository anthropics/life-sciences) closes its instructions with the output rules:

```
Keep the original heading and heading levels; keep `![…](figures/…)` lines you retain exactly as they are; keep bracket citations. Return `section_markdown` only.
```

Claude is told to preserve the original heading and the heading levels. It may drop a figure, but any figure line it retains must stay exactly as written. Bracket citations are kept, and `section_markdown` is the only thing returned. The heading also affects acceptance, because an output that does not start with a heading is rejected and the part keeps its current length.